Human sign-off comes before any distribution of LP (limited partner) statements in the workflow that Anthropic's anthropics/financial-services repository describes, and IR (investor relations) is the party that sends them out afterwards. What the agent contributes is a recommendation, either pass or hold. This boundary appears under the heading "Not guaranteed" in the README for the Statement Auditor managed-agent template, whose slug is `statement-auditor`.